A coworking operator runs a small agent at each of its 90 locations, and at the top of every hour each agent resends the company's permitted networks for Claude "just in case". Some of those calls come back as 429, though the list hasn't changed in weeks.

The Admin API's IP allowlist endpoints (beta, header `anthropic-beta: admin-ip-allowlist-2026-10-22`) allow each organization 60 write requests and 300 read requests per minute. A write counts even when it changes nothing, so 90 identical writes in one minute go over. These limits are separate from those of other Admin API endpoints, which rules out the operator's other admin scripts as the cause.

On a 429, the caller waits for the time given in the `retry-after` header. The operator can also have one job read with `GET /v1/organizations/ip_allowlist` and write only when the ranges differ.